A nonprofit's grant-proposal assistant runs on Claude, and its developer explains each experiment in chat messages that colleagues later can't find. A teammate reading the test report sees that one version scored higher and has to ask around for the reason.

The eval report in the claude-api skill has a place for this: the Harness Changes panel, which shows how a variant (`v1`, `v2`, ...) differs. Two files in the variant's directory feed it.

`change.md` supplies the rationale, a written account of what changed and why. Its first non-heading line also serves as the variant's one-line description. Without it, a reader can see that a metric moved but not what caused it.

`change.patch` supplies the diff view. It is a unified diff of the harness files that were edited, cut against the real source paths.

The developer should write both for every non-baseline variant, since omitting them triggers no error.